**Measuring how long a connector request waited**

The time between a member asking for a directory connector and the decision on that request comes from two RFC 3339 datetime strings formatted like `"2019-12-27T18:11:19.117Z"`. The moment of asking is in `created_at`, and the moment of the decision is in `resolved_at`. A request that is still `pending` has null for the second value, so a calculation must handle that case. Both fields belong to the entries returned by the Claude API's List Connector Request Requesters endpoint, part of the beta Connectors API for Claude Enterprise (header `anthropic-beta: ce-connectors-2026-09-16`, not offered with HIPAA readiness enabled).